The top-level `usage` object in a server-side fallback response covers one attempt only: the one that produced the returned message. It never sums tokens from different models. The per-attempt record sits in `usage.iterations`. Server-side fallback is a Claude API beta that retries a refused request on another model. In this abridged example, `FALLBACK_MODEL_ID` stands for the answering model, and the declined attempt's 535 input tokens are absent from the top-level count:

```json
{
  "usage": {
    "input_tokens": 412,
    "output_tokens": 264,
    "iterations": [
      {"type": "message", "model": "claude-fable-5", "input_tokens": 535, "output_tokens": 0},
      {"type": "fallback_message", "model": "FALLBACK_MODEL_ID", "input_tokens": 412, "output_tokens": 264}
    ]
  }
}
```